"Building with MCP and Claude Code: Sentry's 0 to 1 Story" is an on-demand webinar that includes live demonstrations alongside its spoken account. The demonstrations show how Sentry uses Model Context Protocol (MCP) with Claude in the solutions the company has built. The session also presents practical use cases for Claude Code in professional development environments, ranging from code review automation to complex refactoring tasks.